**I assumed that in RAG the user's question goes straight into the vector database as plain text, or maybe through some separate query model. Which is it?**

Neither. In the retrieval-augmented generation (RAG) pipeline from Claude Academy's "Building with the Claude API" course, the question goes through the same embedding model that you used on the text chunks. That turns the query into an embedding, a list of numbers.

You send this query embedding to the vector database and ask it for the most similar stored embeddings. In the course's example, asking what the software engineering department did this year returns the software engineering chunk, since its embedding is the closest match.